**Q: My understanding is that once the Messages API is under our BAA with Anthropic, every tool and option in it is covered too. Is that right?**

No. The Claude Messages API is an Eligible Service under Anthropic's Business Associate Agreement (BAA), but coverage inside it is limited to a specific list: prompt caching, structured outputs, memory, web search, the bash tool and the text editor tool. Any Messages API feature not on that list is not covered. Those six features are covered under versions of the BAA accepted after 4/1/26, so check when your organization accepted its agreement. To use the first-party API with protected health information (PHI), your Primary Owner must also sign a BAA and ask your Anthropic contact or the Sales team to turn it on.